Moving a cost dashboard between Claude Platform's two usage reporting APIs changes how the default workspace is labeled. Code that expects to find the default workspace's usage and cost under its actual `wrkspc_` ID matches the Usage and Cost Analytics API. Code that treats a `null` value of `workspace_id` as the default workspace matches the reports of the legacy Usage and Cost API.